**When the orchestrator continues and when it answers**

Continuing a paused response takes no extra user message in Anthropic's orchestration-mode example for the Claude API, a Python SDK agent on `claude-opus-5-6` that can fan out to subagents. The loop has already stored `response.content` as an assistant turn, so it just sends another request. A turn finishes under either of two conditions: no tool calls appear in the content, or the response ended for a reason other than `tool_use` or `max_tokens`. The concatenated text blocks then become the answer. The field being inspected is `stop_reason`, and the value that triggers the plain repeat call is `pause_turn`.

```python
if response.stop_reason == "pause_turn":
    continue
calls = any(block.type == "tool_use" for block in response.content)
if response.stop_reason not in ("tool_use", "max_tokens") or not calls:
    return "".join(b.text for b in response.content if b.type == "text")
```